**Dropdown in a Claude Code mod: how do I define the choices?**

Use the `Select` element, available in the terminal, the Desktop app, and VS Code. Its choices go in `options`, and its callback is `onSelect(value)`, which Claude Code calls in your module when the user picks from the list.

```javascript
Select({
  key: 'size',
  options: [
    { value: 'sm', label: 'Small' },
    { value: 'lg', label: 'Large' },
  ],
  onSelect: pickSize,
})
```

`pickSize` is your own function. Two rules apply to `options`: the list needs at least one choice, and the values have to be unique. An empty list or two choices that share a `value` breaks those rules. Every `Select` also needs a `key` prop, like the `'size'` shown here.